**Error text from a browser use executor**

The `content` of an error result in the Claude API's browser use tool (`browser_toolset_20260801`) is text that Claude reads. On models that support the tool, such as Claude Sonnet 5, Claude adapts to what the error says, so the executor (your code that runs the browser calls) should write specific messages. This one gives Claude something to act on:

```text
Error: Navigation to https://example.com/status timed out after 30 seconds. The page may be unavailable.
```

A bare message like the following does not:

```text
Error: navigation failed
```